**Q: We're privately held. I assumed that Deloitte's listing as a Claude partner only talks about Fortune 500 clients. Is that so?**

No, Deloitte's listing names private companies too. On the Claude marketplace's Service partners page, a directory of certified experts who help organizations roll out Claude, Deloitte says its clients include nearly 90% of the Fortune 500 and more than 8,500 U.S.-based private companies. It describes its services as audit, consulting, tax and advisory. Deloitte is listed in the Global Premier tier, one of the directory's three tiers along with Preferred and Select.